A backend developer at a small logistics company notices that the notes file Claude reads about her project has drifted. It still mentions a folder that was renamed months ago, and things she explained in last week's sessions never made it in. She wants something that helps keep that file accurate.

The CLAUDE.md Management Plugin addresses this. It lives at `plugins/claude-md-management` in Anthropic's `claude-plugins-official` repository on GitHub, the repository that holds Anthropic's own plugins for Claude and the marketplace of the same name for Claude Code. The plugin provides tools to maintain and improve CLAUDE.md files, which serve as project memory. It covers three jobs: auditing the quality of those files, capturing learnings from a session, and keeping project memory current. Her stale folder reference is a case for the audit, and her lost explanations are a case for capturing session learnings.